# Idle connections and time limits in the Anthropic Python SDK

An idle connection is one that stays open while no data crosses it. Some networks might drop such connections after a certain period. For a Claude API call, the consequence can be a request that fails or times out without any response from Anthropic.

## Where the risk is highest

A non-streaming request waits for the complete message. For this reason a large `max_tokens` value should be avoided without streaming, and the streaming Messages API is worth considering for longer-running requests.

## What the SDK does at the socket level

The SDK turns on a TCP socket keep-alive option to lessen the effect of idle connection timeouts on some networks. A developer can override this by supplying a custom `http_client` option when creating the client.

## Two different default limits

| Request type | Default limit |
| --- | --- |
| Non-streaming | Times out after 10 minutes |
| Streaming, once started | Fails after 5 minutes with no data |

A timeout surfaces as `APITimeoutError`, and the SDK retries timed-out requests twice unless configured otherwise.

The streaming limit concerns a period without data. To adjust it for one call, pass `timeout` to `with_options()`, using `None` to remove the limit:

```python
with client.with_options(timeout=None).messages.stream(
    max_tokens=1024,
    messages=[{"role": "user", "content": "Draft a long essay"}],
    model="claude-opus-5-6",
) as stream:
    print(stream.request_id)
```

Placing `timeout` on the client is the broader choice, since it alters the non-streaming limit as well.